# Decision guide: delete, archive or cancel in the Anthropic Python SDK's beta resources

The method for retiring an object depends on the resource. This guide covers four beta resources in the Anthropic Python SDK: skills, user profiles, dreams and tunnels.

**For a skill, use delete.** `client.beta.skills.delete(skill_id)` sends DELETE /v1/skills/{skill_id} and returns a `BetaDeletedSkill`. The methods listed directly on `client.beta.skills` are create, retrieve, list and delete. To look through skills first, call `list(**params)`, which sends GET /v1/skills and returns a `SyncPageCursor[BetaSkill]`.

**For a user profile, use delete.** `client.beta.user_profiles.delete(user_profile_id)` sends DELETE /v1/user_profiles/{user_profile_id} and returns a `BetaDeletedUserProfile`. When the profile only needs a change, `update(user_profile_id, **params)` sends POST to that path instead. It returns a `BetaUserProfile`, as do `create(**params)` (POST /v1/user_profiles) and `retrieve(user_profile_id)` (GET /v1/user_profiles/{user_profile_id}). `list(**params)` (GET /v1/user_profiles) returns a `SyncPageCursor[BetaUserProfile]`.

**For a dream, choose cancel or archive.** `client.beta.dreams.cancel(dream_id)` sends POST /v1/dreams/{dream_id}/cancel, and `client.beta.dreams.archive(dream_id)` sends POST /v1/dreams/{dream_id}/archive. Each returns a `BetaDream`, the same type that comes from `create(**params)` (POST /v1/dreams) and `retrieve(dream_id)` (GET /v1/dreams/{dream_id}). `list(**params)` (GET /v1/dreams) returns a `SyncPageCursor[BetaDream]`.

**For a tunnel, use archive.** `client.beta.tunnels.archive(tunnel_id)` sends POST /v1/tunnels/{tunnel_id}/archive. Its result is a `BetaTunnel`, matching `create(**params)` (POST /v1/tunnels) and `retrieve(tunnel_id)` (GET /v1/tunnels/{tunnel_id}). `list(**params)` (GET /v1/tunnels) returns a `SyncPageCursor[BetaTunnel]`.

Return types follow the verb across these four resources. The two DELETE calls return a separate type for the deleted object, while the archive and cancel calls are POST requests that return the resource's ordinary type.